Slow-selling products can be discounted, bundled or paused, and they appear under "Reposition or pause". Middle performers need continued visibility but no heavy lift, which places them under "Hold steady". Anything arriving next month that calls for positioning now belongs in "Seasonal opportunities", while a data-based bundle, discount or free-trial strategy goes in "Recommended offers". These four headings are part of the 30-day brief that Claude writes with the content-strategy skill in Anthropic's Small Business plugin.